`anthropic-version` is an optional request header, of type string, that the Claude API's List RBAC Group Members endpoint accepts. The endpoint is in beta and serves Claude Enterprise organizations only. The example request for it sends the value `2026-10-21`:

```bash
curl https://api.anthropic.com/v1/organizations/rbac_groups/$RBAC_GROUP_ID/members \
    -H 'anthropic-version: 2026-10-21' \
    -H "Authorization: Bearer $ANTHROPIC_API_KEY"
```

Because the header is optional, the endpoint does not require it on a request.